# Five assumptions about Claude API errors that turn out to be wrong

**"A 200 means the call worked."** For a streaming response delivered over server-sent events (SSE), the Claude API can send the 200 first and report an error partway through. Status-code handling does not cover that failure, and the Claude SDK will not retry it. The application must catch the error while it reads the stream.

**"We are under our rate limits, so a 429 is impossible."** Ramp limits say otherwise. When an organization's usage climbs sharply, a 429 `rate_limit_error` can appear even though its rate limits have not been reached.

**"Every 401 needs a new key."** When the message opens with `CORS requests are not allowed for this Organization`, the credential is not at fault. The request carried the `Origin` header that browsers add, and an organization or workspace setting forbids direct browser calls. Editing the browser request does not fix it, so the call has to move to your own back end.

**"A broader IAM role cures any Google Cloud 403."** On Claude Models on Google Cloud (Anthropic managed), the text `Permission 'UNKNOWN' denied` signals a route that Google Cloud does not offer. No role grants access to it, and the thing to inspect is the path in the request.

**"A conversation can be picked up from any organization."** In Claude Code and the Claude Agent SDK, continuing a conversation that comes from another organization can end in a 403. When that status appears on a continued conversation, ask which organization the conversation came from.